Picture two customer-managed encryption keys disabled at the same moment in a Claude API organization. The workspaces on the first key each receive about one Messages API request a minute, so the failure notice usually lands within 30 minutes, possibly while requests are still succeeding. No request touches the second key, so Anthropic never observes the key management service (KMS) refusing it, and no notice might come. A key with light traffic is reported more slowly than the first. The notice is the `external_key.failed` event of organization webhooks (beta).